While adding duplicate protection to a subtitle-translation tool, a developer assumes that everything arriving from the agent's live feed has an identifier. Testing shows otherwise: some items have none, so there is nothing to look up in the set of things already handled.

Those items are live previews. On a Claude Managed Agents session event stream, live previews carry no `id`, and a loop that dedupes on event ID should step over them before it consults the set. In the TypeScript SDK, where `stream` comes from `client.beta.sessions.events.stream(session.id)`:

```ts
for await (const event of stream) {
  if (!('id' in event)) continue // live previews have no id
  if (!seenEventIds.has(event.id)) {
    seenEventIds.add(event.id)
    handle(event)
  }
  if (event.type === 'session.status_terminated') break
  if (event.type === 'session.status_idle' && event.stop_reason.type !== 'requires_action') break
}
```

This early `continue` is for previews only. Events already seen must still reach the two exit checks at the bottom.